Tomorrow morning a customer success manager meets an account she last spoke with in the spring, and she remembers little beyond the contact's name. Her earlier calls were recorded in Grain. Meeting Memory by Grain, a Claude marketplace plugin, includes a component called `prep-me`, which its listing describes as preparing the user for an upcoming conversation using Grain meeting history. It is meant for requests where the user asks for prep or a briefing on a meeting, a person or an account. She can phrase her request around any of the three: prep for tomorrow's meeting, a briefing on the contact, or a briefing on the account as a whole. In each case the preparation draws on past Grain meetings.